A research assistant on Claude Opus 5.5 shortens long sessions by summarizing old material while keeping the newest exchanges word for word. Its developer likes that design and also likes that the summary is written without pausing the user. He wants both without discarding the model's reasoning.

The two patterns are keep-tail compaction and background compaction. Built by hand on the client, they rewrite earlier turns, which breaks preserved thinking, the Claude API check that each `thinking` block still matches the conversation before it.

On-demand compaction, available under the `compact-2026-09-04` beta, is the feature that fits. With the beta, keep-tail and background compaction become append-only, meaning they no longer count as edits to what was sent. If he cannot adopt the beta, no append-only client-side form exists, and the recommended shape is simple compaction performed synchronously.